"System prompt or skill: decide by frequency" is the placement rule in Anthropic's "A guide to the anatomy of effective commerce agents." The main factor is how often the agent needs a set of instructions, because loading a skill costs a model turn. As a starting point, anything relevant to a third or more of traffic, whether anticipated before launch or observed in production, goes in the system prompt, and the rest goes in skills. The guide adds that this depends on traffic distribution and on the behavior evals show.